A freelance developer, Tomás, has just finished a client's marketing site in Claude Code, and the client wants to review every revision before it goes live. He needs a way to publish straight from his coding session and hand over a link for each change. Netlify Enterprise, as described in its Claude Marketplace listing, covers both needs. Under "Deploy from Claude to production", the listing says teams can ship apps, sites and agents directly from Claude Code or from Claude artifacts to a global edge network. It also says preview URLs are produced on every change. For Tomás, each revision would come with its own preview address that the client can open and check. The same path applies if the work had started as a Claude artifact instead of in Claude Code.